**Claude Code settings that follow you into every project**

A notification hook, a preferred model or a set of allow rules can be defined once for all your Claude Code projects on a machine. No new format is needed: permissions, hooks, model and environment variables are written just as in a project's `settings.json`. The file to put them in is `~/.claude/settings.json`, which project settings files outrank.